The single agent loop kit (GitHub repository anthropics/single-agent-loop-kit) is licensed under Apache-2.0 and provided AS IS. Its issues and pull requests are not monitored, so the README says that fixes for bugs and implementation of feature requests cannot be guaranteed. It invites users to fork the kit and adapt it to their own system. The README also labels the project a reference implementation that is not maintained and not accepting contributions.